A contract-drafting product has Claude pass a long draft as the argument to a tool that inserts text into the editor. The developer wants users to watch the draft appear as it is written, and she has been splitting one tool call into many small ones to fake that effect.

Fine-grained tool streaming addresses this on the Claude API. It launched in beta on June 11, 2025, and let Claude stream tool use parameters (the arguments of a tool call) without buffering or JSON validation. At launch, a request enabled it with this beta header value:

```
fine-grained-tool-streaming-2025-05-14
```

The date inside the header, May 14, differs from the launch date, so copy the string exactly. Because the parameters streamed without JSON validation, her editor code should check the JSON itself before acting on it.